**Refusals caused by raw control characters**

Tab and newline are allowed, but any other raw control character gets the command rejected. Claude Code adopted this rule on October 5, 2026, in release 2.1.290, and paired the refusal with a message pointing to the location of the offending characters. The rule covered the `!` shell commands found in skills and in custom commands.